Should a speedup disappear from the options just because it is too expensive? In Claude API latency optimization it does not. Hedged requests, fast mode and other changes that raise spending are still described along with what they would cost, even when the price exceeds what the application's owner allows. The yardstick is the cost limit per task: a figure the owner has set or, when none was given, the assumption that a task should cost no more than it does today.